**Worked example: summarizing a stack of quarterly reports with Claude in one batch (Python)**

An analyst has three financial reports as local PDF files and expects many more each quarter. The tool for this kind of volume on the Claude API is the Message Batches API, which takes many PDF requests in a single call.

```python
import base64
import anthropic

paths = {
    "report-north": "north.pdf",
    "report-south": "south.pdf",
    "report-west": "west.pdf",
}

requests = []
for name, path in paths.items():
    with open(path, "rb") as f:
        pdf_data = base64.standard_b64encode(f.read()).decode("utf-8")
    requests.append(
        {
            "custom_id": name,
            "params": {
                "model": "claude-opus-5-6",
                "max_tokens": 1024,
                "messages": [
                    {
                        "role": "user",
                        "content": [
                            {
                                "type": "document",
                                "source": {
                                    "type": "base64",
                                    "media_type": "application/pdf",
                                    "data": pdf_data,
                                },
                            },
                            {
                                "type": "text",
                                "text": "What are the key findings in this document?",
                            },
                        ],
                    }
                ],
            },
        }
    )

client = anthropic.Anthropic()
message_batch = client.messages.batches.create(requests=requests)
print(message_batch)
```

The loop builds one entry per report. Every entry has two keys at its top level: `custom_id`, a label that the developer chooses, and `params`, which wraps `model`, `max_tokens` and `messages`. The finished list goes to `client.messages.batches.create` in the Python SDK as its `requests` argument.

Within `params.messages`, the user turn carries two content blocks. First comes the `document` block, whose `source` has the type `base64`, the media type `application/pdf` and the encoded file in `data`. A `text` block with the question follows it, which matches the recommended practice of placing PDFs before text.

Batch processing is asynchronous, so submitting the three reports is only the first stage. The analyst's program checks the batch's progress afterward and collects the summaries when processing has ended.